A systems administrator at a construction company has already let estimators share with the site managers' group in Claude. One estimator reports that he still can't give his skill to that group, and the administrator needs to find what is missing.

Sharing skills with groups on Claude Enterprise, in beta as of August 13, 2026, depends on more than the group's own settings. The administrator has three things to check:

1. In Organization settings > Groups, open the group and confirm who can share with it.
2. In Organization settings > Plugins & skills, turn on "Share with groups". This is required for skills in addition to the group setting.
3. If the organization uses custom roles, confirm that the member's role also allows it.

The first step is done here, so the Share with groups setting comes next, followed by the estimator's role if the company uses custom roles.